**`code_execution_20260120`**

`code_execution_20260120` is the tool type that the Claude Cookbook's "Cost Optimization on the Claude API" notebook (August 9, 2026) uses to add the code execution tool to a Claude API request. The definition has two fields, `type` and `name`, and goes into the request's tools list. In this Python code, `TOOLS` is the agent's existing list of tool definitions:

```python
code_exec = {"type": "code_execution_20260120", "name": "code_execution"}
tools = TOOLS + [code_exec]
```